**Q: We have a monorepo where each team works in its own subfolder. Can each subfolder report Claude Code usage to a different claude.ai Project, with a repo-wide fallback?**

Yes, on Claude Code v2.1.339 or later. When you start Claude Code in a subfolder of your Git checkout, an `attributionProject` in that subfolder's `.claude/settings.json` takes precedence over one in the checkout's root folder. If the subfolder sets none, Claude Code can use one from `.claude/settings.json` in the folders above, up to the root. That upward lookup is unlike how other keys behave.

On Linux and macOS, Claude Code skips the repository's settings files above your starting subfolder if another operating system account owns the repository. Reading the key from a repository's files also requires trusting that folder, or a folder above it whose trust covers it.